Starting a new Teams chat through Claude can be set to Always allow, but the neighboring Teams actions are treated differently. Sending a chat message, posting in a channel, and replying in a channel belong to a group that also includes creating, changing, deleting, or responding to a calendar event, plus sending or forwarding an Outlook email, sending a draft, and setting automatic replies. Together these are the Microsoft 365 connector's 11 limited write tools, which by default need confirmation for each use in Team and Enterprise organizations that added the connector before November 9, 2026.